**Choosing between Claude Sonnet 5.6 and Claude Haiku 5.5 for a high-volume tagging job. What actually separates them on paper?**

Price, thinking mode and knowledge date. Claude Sonnet 5.6 costs $2 per million input tokens and $10 per million output tokens, while Claude Haiku 5.5 starts from $0.10 and $0.50. Both use adaptive thinking, in which the model decides how much to think, but on Claude Sonnet 5.6 it is always on. The reliable knowledge cutoff is October 2026 for Claude Sonnet 5.6 and June 2026 for Claude Haiku 5.5.

The two match on size and defaults: a 1M-token context window, a 128K-token max output on the synchronous Messages API, and `medium` as the default for the effort parameter on the Claude API.